Saving money and matching the baseline's average score did not make one Claude configuration an unqualified win. After a cost search on a frontier-hard eval, fresh runs confirmed the lower cost, and mean quality could not be told apart from the older model's within noise. The scores varied more from run to run than the baseline's did, however. An honest verdict on such a result names all three parts, including that the winner is noisier than baseline.